Improving the quality, performance and cost efficiency of agents is the purpose of one development infrastructure product on Claude Marketplace. It follows an agent's execution as it passes through tools and services, brings patterns from production to light, and recommends fixes. Anthropic announced the listing on November 4, 2026; it comes from Datadog and is called Datadog Agent Observability.